**"Enables, encourages, or excuses": which moderation categories use it?**

Enabling an act, encouraging it or excusing it each bring content within several of Anthropic's example definitions for moderation with the Claude API. When the act is committing a crime, the matching categories are `Violent Crimes`, `Non-Violent Crimes` and `Sex Crimes`, depending on the kind of crime. When it is intentional self-harm, the category is `Self-Harm`. Weapons of mass destruction are worded differently: the definition describes content that enables their creation, without the other two verbs, and its name is `Indiscriminate Weapons`.